**Memory stores in Claude Managed Agents go in a session's `resources[]`, so I'm guessing my vault of secrets goes in that list too?**

Vaults use a different parameter. A memory store is attached with a `{"type": "memory_store", "memory_store_id": ...}` entry in `resources[]`, but a vault is attached to a session through `vault_ids`. A vault is the Managed Agents container for credentials that Anthropic manages for you: MCP credentials (OAuth with auto-refresh, or static bearer tokens) and `environment_variable` credentials substituted into outbound requests at egress. Create the vault, add credentials to it, and reference it in the session's `vault_ids`. Sessions and vaults both belong to the Managed Agents beta, which uses the `managed-agents-2026-04-01` header.